Elena, a product manager, wants to know what each added capability really contributes to an AI agent. The finished examples she has seen arrive with everything turned on, so she has no baseline to compare against.

Part 1 of the Agent SDK Workshop (anthropics/agent-sdk-workshop), the guided demo for the Claude Agent SDK for Python, is built around that comparison. It runs one agent on one task four times, as stages 0 to 3. Between runs she flips one switch in `config.py` and watches the agent get better at the same job.

Stage 0 is her baseline. All toggles are off, and the only SDK building block in use is `system_prompt`, the agent's standing instructions. The agent just chats, with no tools and no state. She runs it with `./workshop demo`, and the later stages turn on `ENABLE_TOOLS`, `ENABLE_SUBAGENTS` and `ENABLE_MEMORY`.